A wrapper library used by a grant-writing assistant adds the `fallbacks` parameter to every outgoing Claude API call. The app's own code also retries refusals and attaches the token that came with them. Those retries fail with a 400 `invalid_request_error`:

```text
fallback_credit_token: cannot be combined with `fallbacks`
```

The token comes from fallback credit, a beta enabled with the `fallback-credit-2026-07-01` header. When redeemed on a retry to a permitted fallback model, it credits the part that the first model read from its cache. A request that carries the token can't also set `fallbacks`, and this message means that the retry set it.

The fix is to remove `fallbacks` from the retry. The developer changes the wrapper so that it leaves the parameter out whenever a token is attached, then sends the retry within the token's 5-minute lifetime.